**How do I add a line break to my Claude Code prompt? I hop between several terminals and would rather not configure each one.**

Two methods fit your situation. Typing `\` and then pressing `Enter` works in all terminals, and `Ctrl+J` works in any terminal with no configuration. Either one lets you write multiline input wherever you run Claude Code.

`Option+Enter` is also available on macOS, but it needs setup first: you have to enable Option as Meta in the terminal. That makes it the weaker choice if you want to avoid per-terminal settings.

For text that already has many lines, such as a code block or a log, skip the shortcuts and paste it directly into the prompt.